**Making an approval rule depend on size, author, branch or risk**

The number of changed lines, the account that opened a pull request, and the target branch are facts that an approval rule can read. So is a model's judgment of something like the risk of a change, which is called a classifier's answer. In Claude Approvals, the GitHub pull request check in public beta for Team and Enterprise plans, the part of a rule that reads these inputs is its condition. CI results are out of its reach, which is why CI needs a separate required check in GitHub.